A bare `break` inside a Go `switch` exits only the switch, so a Claude Managed Agents stream loop written that way keeps calling `stream.Next()` after the turn has ended. Since the exit conditions are detected in cases of the `AsAny()` type switch, the loop carries a label, `events:`, and those cases use `break events`. The types below are from the beta namespace of the Anthropic Go SDK.

```go
events:
for stream.Next() {
    switch event := stream.Current().AsAny().(type) {
    case anthropic.BetaManagedAgentsSessionStatusIdleEvent:
        if event.StopReason.Type != "requires_action" {
            break events // exits the for loop
        }
    }
}
```